Halfway through an afternoon session, a mobile developer notices that a tool his own Claude Code plugin registered has vanished. His administrator had just pushed an `allowedMcpServers` list into managed settings.

Claude Code's sec-default mod judges registered tools again at `tool.list`, the event that builds the tool pool. A tool whose entry says a `user`-tier plugin registered it (`registeredBy`) is left out while the mod's `tool.register` rule would refuse it. An allowlist arriving mid-session takes the tool away, and it returns when the list goes. With no policy to read, or if the hook fails, every such tool is left out.

Organization plugins and built-ins keep their tools, and a server a person configured is untouched. One gap remains: an organization's own hook that writes an entry anew without `registeredBy`, or refuses the listing, keeps the tool from this rule.